**Q: We're moving a cache-heavy workload between Claude models. Does the discount for reading from the prompt cache follow us?**

Not necessarily, because a cache read is priced as a percentage of the base input price and that percentage depends on the model:

- 2.5%: Claude Fable 5.2, Claude Mythos 5.2, Claude Fable 5.1, Claude Mythos 5.1
- 5%: Claude Opus 5.6, Claude Opus 5.5, Claude Sonnet 5.6, Claude Sonnet 5.5
- 10%: other models, including Claude Mythos 5

In dollars per million tokens, Claude Mythos 5 ($10 input) reads at $1, Claude Fable 5.2 ($8 input) at $0.20, and Claude Sonnet 5.6 ($2 input) at $0.10. Recalculate with both the new model's percentage and its input price.